**A `tool_addition` block that defines a custom `wait` tool**

A `tool_addition` block that defines a custom tool named `wait` replaces the async wait tool in a Claude Messages API conversation. A later reference to `wait` doesn't bring the wait tool back until the conflict is fixed. Give the custom tool another name in every block that defines it, and rename its earlier calls in `messages`. If Claude never called that tool, you can remove the block instead. When a `tool_removal` block also withdrew the wait tool, add the tool back too.